Choosing a key for stored channel records matters in the Claude Tag API (beta, Claude Enterprise only). The API's own `slch_` and `slws_` IDs go stale and answer `404` after either of two events: being removed and set up again, or, for a channel, having its record replaced when someone repeats setup in claude.ai with read-only mode off. Use Slack's own IDs as the key. Passing them to List Slack Channels as `slack_workspace_id` and `slack_channel_id` looks the channel up again.